Code that changes `system`, `tools`, or earlier messages needs a check before it moves from Claude Fable 5.1 to Claude Fable 5.2 or Claude Mythos 5.2. The reason is the prefix check. On the two 5.2 models, failing that check produces a 400 error if `prefix_mismatch_behavior` is unset. No account is exempt from this rule, so an integration that ran on Claude Fable 5.1 can start returning 400 errors after the switch.